Group membership in Claude Enterprise can carry permissions, because groups have roles attached to them. For that reason the Admin API treats an invite that also assigns groups as needing extra authority: the Enterprise Admin API key must have `write:rbac_groups` on top of `write:members`. The assignment takes effect once the invitee accepts. To request it, send one or more `rbac_group_`-prefixed IDs to `POST /v1/organizations/invites` in the optional field `rbac_group_ids`.